Moving faster than one's understanding justifies is behind most of the trouble that founders meet in a startup's earliest phase, according to Anthropic, and that phase is where the mistakes with the largest consequences happen. Three forms of trouble are singled out: loss of objectivity, premature scaling, and mistaking building for validating. Anthropic's Founder's Playbook for AI-native startups lists them as the challenges of the Idea stage.